Prompt caching, which reuses shared prompt content marked with `cache_control`, is supported in Claude's Message Batches API. It can lower both the cost and the processing time of batch requests. The Message Batches API already cuts costs by 50 percent for asynchronous processing, and the prompt caching discount can stack with the batch discount when the two features are combined.